**Q: Why does diff #1 in this Claude API cost report not match the top row of the table? Looks like a bug.**

It's intended, because the report uses two orderings. The shortlist table is ranked by savings ceiling. The proposed diffs are numbered in application order: free wins -> effort/budgets -> model. Free wins such as prompt caching cut spend without lowering output quality, so they go first. Effort, budgets and model choice trade cost for intelligence, so they come later.

A model change can therefore top the table and still be the last diff. To prevent this exact misreading, the table must carry the caption "ranked by savings ceiling, not application order". If yours lacks it, add it.